**Briefing: work-product headers in the privacy-legal plugin**

Internal documents produced by the `privacy-legal` plugin, from Anthropic's `claude-for-legal` repository, carry a header chosen according to who is using the plugin. The rule is set in the practice profile template that the plugin's `cold-start-interview` skill fills in.

*The input.* Under "Who's using this", the profile stores one of three roles: lawyer / legal professional, non-lawyer with attorney access, or non-lawyer without attorney access. Non-lawyers also have an attorney contact filled in.

*The two headers.* A lawyer's documents begin with:

```
PRIVILEGED & CONFIDENTIAL — ATTORNEY WORK PRODUCT — PREPARED AT THE DIRECTION OF COUNSEL
```

A non-lawyer's documents begin with:

```
RESEARCH NOTES — NOT LEGAL ADVICE — REVIEW WITH A LICENSED ATTORNEY BEFORE ACTING
```

*Where it applies.* The header is prepended to data processing agreement (DPA) reviews, privacy impact assessments (PIAs), reg-gap analyses, policy-monitor sweeps and triage outputs.

*Where it is left off.* Externally facing deliverables go without it. These include response letters to data subject access requests (DSARs), regulator responses and client communications. The template tells users to confirm the correct marking for their jurisdiction and matter before sending.

*Related records.* The header rule appears under "Outputs", which also names the folder where finished PIAs, DPA reviews and triage results are kept and the convention for naming files. It gives the location of the published privacy policy, the date that policy was last updated, and the date of the most recent policy-monitor sweep, a field that is updated automatically.